**Comparison: four skills in the Pulumi plugin for Claude that do not concern migration**

Four skills in the Pulumi plugin for Claude deal with Pulumi itself rather than with conversion from another tool. They differ in what they work on.

| Skill | Works on | Typical occasion |
|---|---|---|
| `package-usage` | Stacks across a Pulumi organization | A cross-stack audit |
| `provider-upgrade` | Any Pulumi provider | A move to a newer version |
| `pulumi-automation-api` | Pulumi run programmatically | Embedding Pulumi in an application |
| `pulumi-best-practices` | Pulumi TypeScript/Python programs | Writing, reviewing or debugging |

The first two both involve versions, but one reports and the other changes. `package-usage` tracks which stacks in the organization use a specific package and at what versions, which serves to identify outdated or unmaintained package versions across many stacks. `provider-upgrade` carries out the upgrade of a provider and then reconciles the diff, meaning the set of differences, that results. It applies when a user wants to upgrade or update a provider, including by editing files such as `package.json`, `requirements.txt` or `pyproject.toml`.

The last two both involve code, at different levels. `pulumi-best-practices` looks at the Pulumi program: it is meant for questions about `Output<T>` or `apply()` usage, for creating `ComponentResource` classes and for refactoring resources. `pulumi-automation-api` looks at how Pulumi is driven from code. Besides programmatic runs and embedding, it covers orchestrating multiple stacks in code and building a self-service infrastructure portal.